The admin panel of a language-learning app has a dropdown for choosing a Claude model and, beside it, a field for how many tokens Claude may spend reasoning about a grammar explanation. Tomasz wants that field greyed out whenever the chosen model can't accept it.

His field maps to `budget_tokens`, the fixed thinking budget of extended thinking on the Claude API. Five models support extended thinking, so these IDs form his allowlist:

- `claude-mythos-preview`
- `claude-haiku-4-5-20251001`
- `claude-opus-4-6`
- `claude-sonnet-4-6`
- `claude-opus-4-5-20251101`

A request that sets `thinking.type` to `enabled` on a model with no extended thinking fails with a 400 `invalid_request_error`, which tells the caller to use adaptive thinking and `output_config.effort`. Tomasz should also label the field as legacy, because extended thinking is a deprecated setting for earlier models, intended for places where adaptive thinking isn't available.